**Before I run `query()` from the TypeScript Agent SDK, I want to see which Claude Code configuration it would pick up. Do I have to launch the CLI to find out?**

No. `resolveSettings()` computes the effective Claude Code settings for a directory with the merge engine that the CLI uses, and it does so without spawning the Claude CLI. Its signature is `resolveSettings(options?: ResolveSettingsOptions): Promise<ResolvedSettings>`.

```typescript
import { resolveSettings } from "@anthropic-ai/claude-agent-sdk";

const { effective } = await resolveSettings({ cwd: "/path/to/project" });
console.log(effective);
```

The function is alpha, so its API may change before it stabilizes. Its snapshot can also differ from what a live session applies: it doesn't execute `policyHelper`, it doesn't fetch server-managed settings, and it reports `permissions.defaultMode` as-is from every tier.